The Sendcloud plugin for Claude connects a merchant's Sendcloud shipping account to Claude. Its Claude marketplace listing says that, once the account is connected, the merchant can manage the whole delivery journey just by asking. The listing names six parts of that journey: orders, labels, tracking, returns, service points and checkout. What a person can reach through Claude follows the Sendcloud permissions that person already has.